The `multiagent_20261001` block in Claude Managed Agents (beta) fills in defaults for any member left out when an agent is created. `workflows`, which lets the agent start background runs of many agents in phases, defaults to enabled. `subagents`, which lets the agent delegate tasks to other agents, also defaults to enabled. `advisor`, a model the agent consults mid-turn, defaults to disabled.